**Listing a containerized MCP server**

An MCP server shipped as a container image gets into the MCP Registry (in preview) through a package entry that points at the image. A Kubernetes manager on Docker Hub, for instance, is referenced as `docker.io/yourusername/kubernetes-manager-mcp:1.0.0`. The registry type value for Docker and OCI images alike is `oci`, as this full `server.json` shows:

```json
{
  "$schema": "https://static.modelcontextprotocol.io/schemas/2025-12-11/server.schema.json",
  "name": "io.github.username/kubernetes-manager-mcp",
  "title": "Kubernetes Manager",
  "description": "Deploy and manage Kubernetes resources",
  "version": "1.0.0",
  "packages": [
    {
      "registryType": "oci",
      "identifier": "docker.io/yourusername/kubernetes-manager-mcp:1.0.0",
      "transport": {
        "type": "stdio"
      }
    }
  ]
}
```